Giving a Deal Desk session access to MCP credentials takes one parameter, `vault_ids: [ids.vault]`, which is passed only when the MCP toggle in the "New Session" modal is switched on. The vault is where those credentials are kept. The same request also names the agent, the sandboxed environment, and the memory and file mounts. Participants in Anthropic's Claude Managed Agents workshop (cwc-workshops repository) assemble all of this as TODO 2 in `app/api/sessions/route.ts`, where the SDK method they call is `client.beta.sessions.create()`.